**We calibrated the judge for our Claude API eval back when we built it. That's a one-time job, correct?**

No. The judge, the component that grades outputs in your eval, can drift over time, so the original calibration doesn't settle the matter permanently. When drift happens, re-calibrate. This is one part of maintaining the eval as a living suite, alongside adding cases for new failure modes seen in production and hardening items that have become saturated. These habits are worth keeping even if your last audit raised no concerns. A related periodic practice is to give a strong model the cases, the rubric and a few graded transcripts and ask where a reasonable person would disagree with the label.